**Archiving a vault in PHP: do I write `archive(vaultID: ...)` like the credential calls?**

Pass the ID positionally. In the Claude Managed Agents beta, a vault is the store that holds credentials for MCP servers, and the PHP SDK archives one with `$client->beta->vaults->archive`, which takes the vault's ID (a string like "vlt_01ABC...") as a positional argument. The named `vaultID` form belongs to the calls under `$client->beta->vaults->credentials`, where it says which vault a credential lives in.

```php
$client->beta->vaults->archive($vault->id);
```